Fourteen error types describe a failed run of a Claude Managed Agents deployment in the Anthropic Terraform provider. Five have "archived" names: `agent_archived_error`, `environment_archived_error`, `memory_store_archived_error`, `vault_archived_error` and `workspace_archived_error`. Five have "not found" names: `environment_not_found_error`, `file_not_found_error`, `session_resource_not_found_error`, `skill_not_found_error` and `vault_not_found_error`. The remaining four are `mcp_egress_blocked_error`, `organization_disabled_error`, `self_hosted_resources_unsupported_error` and `unknown_error`. All are read-only attributes of `paused_reason.error.error` on the `anthropic_beta_deployment` resource.